A product director at a retail software company had to explain to his board why he wanted to spend on training engineers to work with AI programming tools now, instead of waiting a year.

Anthropic's 2026 State of AI Agents Report makes the case he needed. It argues that organizations embracing AI coding agents strategically are accelerating delivery timelines, optimizing engineering resources and freeing developers to focus on higher-value architectural and problem-solving work. On timing, the report points to the split between organizations that trust agents to lead development and those that use them to assist; 42% let agents lead, with humans reviewing code and setting strategy. The report reads that split as significant upside for organizations that invest early in building expertise and establishing best practices.